Operators whose Claude Code sessions won't start on a self-hosted runner should first note whether the runner set `--use-anthropic-git-proxy`. If it did, open the runner's log and look for either of two things: a git error whose address is on `api.anthropic.com` and includes `/git_proxy/`, or the text `access denied by the git proxy`. This applies to self-hosted environments, the public beta on Team and Enterprise plans that runs cloud sessions on runners deployed in your network.